**Get Bundle Credential (Claude Tag, beta)**

Get Bundle Credential is an endpoint in the Claude API's beta organization API for Claude Tag. It retrieves one credential of a Bundle, where a credential is a secret that the Bundle holds for an outside service. The method is GET, and the path names both the Bundle and the credential:

```
GET /v1/organizations/claude_tag/bundles/{bundle_id}/credentials/{credential_id}
```

The response describes the credential, but no secret is returned in it.